The inventory-planner skill in Anthropic's small-business plugin closes with one line on what was decided: the total buy and the items about to run out. It then offers the most relevant next step with its exact trigger phrase, which is "reorder" (`/restock`) when the owner wants the purchase orders drafted and sent end to end. Up to two more offers may follow from the router's table, such as "cash forecast" (`cash-flow-snapshot`) or "pay the bills" (`/pay-the-bills`). The limit is three offers, and one the owner already declined in the session is never repeated.